**Q: Getting a 400 when updating an old service account via the Claude API. Why?**

Check whether the account has been archived. Archived service accounts cannot be updated, and `POST /v1/organizations/service_accounts/{service_account_id}` (the Update Service Account endpoint) returns HTTP status 400 when you try. That applies whichever field you send, so neither a new `description` nor a new `organization_role` will go through for an archived account. The `ServiceAccount` object includes the fields `archived_at` and `archived_by_actor_id`. Archival is one specific cause of a 400, and the endpoint can also return the Claude API's general HTTP errors, so read the response body if the account turns out not to be archived.